Nobody at a point-of-sale software vendor knows which cloud next year's restaurant clients will choose. The developer of its menu-description writer wants to settle on a model now and still be able to retry declined requests on a second model wherever the product lands.

The retry comes from client-side fallback, SDK middleware that sends a refused Messages API request to the next model in a list. It is in beta, and model support varies by platform. Four models are supported everywhere it is listed: Claude Opus 5.5, Claude Opus 5, Claude Sonnet 5.5 and Claude Haiku 5.5.

That holds on the Claude API, both Claude Models on Google Cloud options, Amazon Bedrock, Amazon Bedrock (bedrock-runtime), Claude Platform on AWS, and Microsoft Foundry hosted on Anthropic or on Azure. Haiku 5.5 carries a caveat for streaming: its refusals have no credit token, which limits retries in a stream.